# Tracking when an org service is added or removed

An org service with a name such as 'external:my-service' can be followed through the Compliance API feed at `GET /v1/compliance/activities`. Its deletion is logged under the type `service_deleted`, and its explicit creation under `service_created`; in both, the name sits in the `service_name` string. The word "explicit" matters. A service can also be created implicitly in the request that creates a service key, which the `service_key_created` activity reports through its `is_service_created` boolean.